`/.well-known/openid-configuration` is the path of a Kubernetes cluster's OIDC discovery document, and its `issuer` field holds the issuer URL that Claude API Workload Identity Federation (WIF) needs when the cluster's API server issues the pods' tokens. Read the document with `kubectl get --raw`, then let `jq -r .issuer` extract that one value:

```bash
kubectl get --raw /.well-known/openid-configuration | jq -r .issuer
```